**`--agent` with plugin-provided subagents in Claude Code**

The `--agent` flag, which runs a whole Claude Code session as a subagent, accepts just the agent name for a subagent that a plugin provides, and Claude Code finds it:

```bash
claude --agent security-reviewer
```

If multiple plugins provide agents with the same name, pass the scoped name, which starts with the plugin name:

```bash
claude --agent my-plugin:security-reviewer
```

For an agent in a subfolder of the plugin's `agents/` directory, include the subfolder in the scoped name, as in `claude --agent my-plugin:review:security`.